Matching issuer, matching `email` claim, matching fetch URL: Google Kubernetes Engine (GKE) pods can get identity tokens just like those of Cloud Run and Compute Engine (GCE), so Claude API Workload Identity Federation (WIF) is configured the same way at Anthropic. Two steps produce that result. Turn on GKE Workload Identity for the cluster, then put the Google service account's email under `metadata.annotations`, using the key `iam.gke.io/gcp-service-account`:

```yaml
apiVersion: v1
kind: ServiceAccount
metadata:
  name: inference-worker
  namespace: prod
  annotations:
    iam.gke.io/gcp-service-account: inference-worker@my-project.iam.gserviceaccount.com
```